"Authority & Decision Rights" is the charter section in which a Model Context Protocol (MCP) Working Group explicitly defines its decision authority. SEP-2149 (created 2025-01-15, Final status) requires it of every Working Group and marks it WG only. It documents which decisions the WG can make at which authority level, while the decision-making process and escalation path come from the governance rules (Sections 1.4 and 1.5). Interest Groups do not make binding decisions, so their charters do not need it.